An engineering team's release bot needs an issue tracker and a wiki. Today it makes one Claude call per service and stitches the answers together by hand.

One call can reach both through the MCP connector, the beta Messages API feature for remote Model Context Protocol (MCP) servers, enabled with a header such as `mcp-client-2026-11-21`. Each server gets its own definition in `mcp_servers`, with `type`, `url`, `name` and `authorization_token`. Each also needs a matching `mcp_toolset` entry in `tools`, whose `mcp_server_name` repeats that name:

```json
{
  "mcp_servers": [
    {"type": "url", "url": "https://mcp.example1.com/sse", "name": "mcp-server-1", "authorization_token": "TOKEN1"},
    {"type": "url", "url": "https://mcp.example2.com/sse", "name": "mcp-server-2", "authorization_token": "TOKEN2"}
  ],
  "tools": [
    {"type": "mcp_toolset", "mcp_server_name": "mcp-server-1"},
    {"type": "mcp_toolset", "mcp_server_name": "mcp-server-2"}
  ]
}
```

These fields sit beside `model`, `max_tokens` and `messages` in the request body, and Claude can then use tools from both servers for a single task.